**I just want to let an existing Claude Tag credential reach one more hostname. The secret isn't changing, so I can leave it out of the request, right?**

Not for that change. The Claude Tag API, a beta for Claude Enterprise organizations, normally keeps whatever fields you omit when you update a credential stored in a Bundle. Some updates are exceptions and must also carry the secret, and adding a host is one of them. No response from the API contains the secret, so you can't read it back first; take it from your own copy, such as your secrets manager. Send it in the `auth` object together with the full `allowed_hosts` list, since that list replaces the stored one.